A school office manager reviewing a recording of the enrollment process notices a ring drawn over each button she clicked. She asks the developer why it is there, since the real website has no such rings.

The ring is an annotation that Anthropic recommends in "Best practices for computer and browser use with Claude" (May 13, 2026) for workflow demonstrations, which are recorded tasks later given to Claude as context. The colored circle at the click location has two jobs. It helps the user verify that the recording captured the right element, and during playback it shows Claude exactly where the action occurred.

Her observation also points to a required step. The playback prompt should clarify that the markers are recording artifacts and not part of the live UI. Anthropic's sample prompt includes the line "The blue highlighting is NOT part of the actual interface". The guidance covers the Claude 4.6 family and Opus 4.7.